Someone deleted an unused profile from the server of a coworking space's room-booking assistant, but `ANTHROPIC_PROFILE` still names it. Nothing went wrong until the TypeScript app upgraded `@anthropic-ai/sdk` to v1. Now the first member who sends a message triggers an `AnthropicError`.

In v0, a profile name in `ANTHROPIC_PROFILE` that matched nothing was skipped. Version 1, which uses Claude API version `2026-10-21`, treats the missing profile as an error and throws on the first request. The remedy is to point the variable at a profile that exists, or to unset it so the lookup continues with the workload identity federation variables and the active profile on disk.

Calling `loadConfig()` with no argument behaves consistently with the client: it follows the same credential order and throws the same `AnthropicError` when the named profile is missing.